A developer setting up Zoom OAuth configuration in a `.env` file has four standard keys to consider. They cover the OAuth client identity (`ZOOM_CLIENT_ID`), the OAuth client secret (`ZOOM_CLIENT_SECRET`), the authorization code callback (`ZOOM_REDIRECT_URI`) and the account-level token grant (`ZOOM_ACCOUNT_ID`). This set of four comes from "Zoom OAuth Environment Variables", a reference in the OAuth skill of the Zoom plugin for Claude, which lives under `partner-built/zoom-plugin` in the GitHub repository `anthropics/knowledge-work-plugins`.